**Q: Our team uses Claude Code, Cowork and Claude Design. I assumed the analytics API lumps a person's daily activity across those into one metrics type. Is that how it works?**

No, each of those products has its own metrics object. The beta organization Analytics API on the Claude platform defines several objects that each describe a single user on a given day, and three of them match the products you listed. `BetaAnalyticsCoreCodeMetrics` holds core Claude Code activity metrics, `BetaAnalyticsCoworkMetrics` holds Cowork activity metrics, and `BetaAnalyticsDesignMetrics` holds Claude Design activity metrics. These three are among the API's per-user, per-day objects and are not the complete list.